The `cancel` method on `client.messages.batches` takes a batch ID and returns the batch object with `processing_status` set to `"canceling"`, spelled with one l. It is part of Anthropic's TypeScript SDK support for Claude's Message Batches API. Requests that were canceled show up in the batch's results with a `result.result.type` of `"canceled"`. Here `messageBatch` is the object returned by `client.messages.batches.create()`.

```typescript
const cancelled = await client.messages.batches.cancel(messageBatch.id);
console.log(`Status: ${cancelled.processing_status}`); // "canceling"
```